**Was the `ls`/`grep` exemption part of the tested advisor prompts?**

*I like that read-only commands skip the checkpoint. Did that version produce the reported gains?*

No, the exemption came later. In the advisor tool's (beta) Haiku coding block and Opus checkpoint block, the Hard rule makes the executor consult the stronger advisor model before its first file write, edit, or state-changing bash call. The sentence exempting read-only orientation commands (`ls`, `cat`, `grep`, `find`) was added after Anthropic took its measurements. So the roughly 7.5 percentage point pass-rate gain for Claude Haiku 4.5 on an internal coding benchmark, and the roughly 7 to 10 point gain for Opus executors on under-calling tasks, both describe close variants of the blocks rather than the exact published wording.